A construction-estimating company is replacing the internal service that signs short-lived JWTs for its back end. The migration checklist covers new keys and a new issuer, and then someone asks how Anthropic will know to trust signatures from the replacement.

The answer is Workload Identity Federation, the Claude Console feature where your organization registers your identity provider so that Anthropic accepts JWTs signed with your keys. In Claude Platform OAuth, which is in beta and can change, the identity provider is that signing service in your own infrastructure.

Registering the replacement belongs on the checklist, because `auth.claude.com` checks each client assertion (the JWT that authenticates your OAuth app) against the keys registered for its issuer. If an assertion fails a check at the pushed authorization request or token endpoint, the response is `invalid_client`, and the app's **Client authentication history** in the Claude Console says which check failed.